**Quantitative triggers for scoping an account into SOX 404 testing, per Anthropic's audit-support skill?**

There are three. The audit-support skill in Anthropic's finance plugin first looks at whether the account balance exceeds the materiality threshold, which it puts at typically 3-5% of a key benchmark. The second factor is high transaction volume, because more transactions increase the risk of error. The third is that the account is subject to significant estimates or judgment. These factors feed the skill's definition of a significant account, meaning one with more than a remote likelihood of containing a material misstatement. The skill notes that auditors ultimately assess materiality.